**Can I import package.json from Anthropic's google-cloud-sdk package?**

I wanted to pull in the package's own `package.json` from my TypeScript project, and I wasn't sure the SDK packages allowed that. Has it ever been supported?

Support arrived in version 1.2.0 (2026-12-09). That release of the google-cloud-sdk package in Anthropic's TypeScript SDK (anthropics/anthropic-sdk-typescript) added support for importing `package.json` from each package. It was the only feature listed for 1.2.0. The release before it, 1.1.0 (2026-10-22), had added API support for message threads, so if you are still on 1.1.0 or an earlier version, 1.2.0 is the release that introduced `package.json` imports.